Each question about Anthropic's computer use reference implementation, `computer-use-demo`, leads to a specific place:

- How is the container built? See the `Dockerfile`.
- What code carries out Claude's desktop actions? It lives in `computer_use_demo/tools`.
- What calls the Claude API and runs those tools? That is the agent loop, `computer_use_demo/loop.py`.
- How are the container, loop and tools operated? Through the web interface.

Switching the demo to the `computer_toolset_20260801` toolset happens in that interface: after picking a model that supports the toolset, select it in the sidebar under **Tool Versions**.